Faster issue resolution helped raise customer satisfaction and retention at one software company, according to an Anthropic case study. The gain traced back to regional performance feedback, which the company was able to spot and address with analysis from Claude, producing solutions better tailored to its global user base. The company in the study is Sourcegraph, a maker of code search and navigation tools.